**Enterprise Admin Console sign-in in Claude Code**

Sign-in to organizations managed in Anthropic's Enterprise Admin Console arrived in Claude Code 2.1.330, released November 20, 2026. A member of such an organization signs in from the terminal:

```bash
claude auth login
```

After that command, Claude Code applies the organization's settings and uses the organization's cloud provider or gateway. Both the settings and the choice of provider or gateway come from the organization that the person signed in to.